A plot that Claude generated two months ago can still be retrieved if code execution created it as a file in the Files API and nobody has deleted it. The retention of up to 30 days governs data in the code execution tool's sandbox container, whereas these Files API files remain until their owner removes them. Retrieval goes through one HTTP request, with the file's ID in the path: `GET /v1/files/{file_id}/content`.